Admins who can modify MCP tunnels, federation rules and service accounts do that work in the Claude Console, so their sessions are part of a tunnel deployment's security. To make an identity provider's session controls apply to those admins, an organization running MCP tunnels (in research preview on Claude Platform) should turn on single sign-on, or SSO.